**A sent Claude Code channel event is not a processed event**

A channel server (an MCP server that pushes events into Claude Code, in research preview) can't learn from the send call whether Claude has handled an event. Claude Code never acknowledges these notifications, so the only thing a completed send shows is that the message was written to the transport. That write is the point at which the `await` on `mcp.notification()` finishes, where `mcp` is the TypeScript `Server` instance from `@modelcontextprotocol/sdk`.

```ts
await mcp.notification({
  method: 'notifications/claude/channel',
  params: { content: 'build failed on main', meta: { run_id: '1234' } },
})
// Reaching this line confirms the write only
```